A podcast-hosting startup has a Python worker that drafts show notes and a TypeScript server that answers creators' questions. Both must reach Claude through the company's Azure account, and the developer assumes the two languages install matching packages.

They differ for Claude in Microsoft Foundry. Python uses the standard `anthropic` package, while TypeScript has a dedicated one, `@anthropic-ai/foundry-sdk`. If the services authenticate with Microsoft Entra ID, each also needs the Azure Identity library for its language.

Python:

```bash
pip install -U "anthropic"
pip install azure-identity
```

TypeScript:

```bash
npm install @anthropic-ai/foundry-sdk
npm install @azure/identity
```

In each block, the first line installs the SDK. The second is for Entra ID authentication, and the library's name is `azure-identity` on pip and `@azure/identity` on npm.